To stop paying for Claude Pro or Claude Max, start by logging in to the account that holds the plan. Your initials or name appear in the bottom left corner; click there, open Settings and go to Billing. The control you need is the "Cancel" button, located in the Cancellation section of that page. The cancellation then takes effect when the current billing period ends.